An operations lead at a financial services firm wants the company's customer portal available in more languages. He has heard that Lokalise, a localization platform, is a tool for developers, and he wonders whether a business like his is among the customers it serves.

The developer association reflects where Lokalise began. According to the Lokalise case study on claude.com, the company started out serving developers and product managers and has since evolved to support enterprises across technology, financial services and healthcare. It also supports startups that are entering new markets.

His sector is therefore one of the three enterprise industries the case study names. The platform he would be evaluating combines automation, AI orchestration and collaboration, and it uses Claude to power its AI translation engine.